**Open in New Window, Open in Side Bar and Open in Terminal**

In the Claude Code VS Code extension, **Open in New Window** starts a new conversation in a separate window, **Open in Side Bar** opens Claude in the sidebar, and **Open in Terminal** opens Claude in terminal mode. None of the three has a listed keyboard shortcut. On Claude Code v2.1.330 or later, binding a key to `claude-vscode.sidebar.open` with these arguments prefills a new sidebar conversation:

```json
"args": { "prompt": "Review this file" }
```